**McpOauthValidate: the operation with no vault counterpart**

McpOauthValidate validates an MCP OAuth credential, and it is the single operation that credentials have beyond those of vaults in Claude Managed Agents (beta). A vault is a store of secrets managed by Anthropic, and a credential is one secret within it. Both resources support create, list, get, update, delete and archive. That gives vaults six operations, while credentials reach seven once McpOauthValidate is counted.